A running-coach app has two pieces that call the Claude API. One writes a weekly training plan while the runner holds the phone and looks at a blank card. The other writes a summary into a database after each workout syncs, with nobody looking.

Streaming, which delivers a response as it is produced, fits only the first. It shortens the wait people feel more than it shortens the total time, so it helps when someone watches the response arrive. For the workout summary, a caller nobody watches, streaming is not a relevant latency change.

The developer should therefore propose streaming for the training plan and describe the benefit honestly as mostly felt wait. Like any latency change, it counts as a win only after an eval shows quality held and a measurement shows the wait fell on this workload.